`build-manifest.mjs`, the manifest script in Anthropic's claude-for-msft-365-install plugin, splits configuration for the Claude Office add-in across two parts of the taskpane URL. Six sensitive settings are placed after the `#`: `gateway_token`, `azure_api_key`, `google_client_secret`, `otlp_headers`, `inference_headers` and `mcp_servers`. Every other setting is written as a query parameter. Any manifest that was built with an earlier version should be regenerated and redeployed.